**Q: Who administers the Claude certification exams, and what do I get if I pass?**

A: Anthropic works with Pearson to deliver the Claude Certification Program, drawing on Pearson's global assessment and credentialing infrastructure. The exams are delivered through Pearson Professional Assessments. Every one of them is proctored, which means it is taken under supervision, and test takers must validate their identity before beginning. Anthropic describes the exams as securely administered. A candidate who passes receives a digital badge, which is issued through Credly by Pearson.